**Migration guide: moving an existing Foundation Models feature onto Claude**

An app that already calls Apple's on-device model through the Foundation Models framework can reach Claude without rewriting its session code. Claude for Foundation Models, a Swift package in beta for iOS 27, macOS 27, visionOS 27 and watchOS 27, makes Claude conform to the framework's `LanguageModel` protocol. The framework then treats Claude as a server-side language model.

*What stays.* Calls on `LanguageModelSession` carry over. `respond(to:)`, streaming, guided generation and tool calling work with Claude the way they work with the on-device model or any other Foundation Models provider.

*What changes in the project.* Once the package has been added, the app target has to name `ClaudeForFoundationModels` among its dependencies. Files that create the model gain a second import next to Apple's own:

```swift
import FoundationModels
import ClaudeForFoundationModels
```

*What changes at the call site.* The session receives a `ClaudeLanguageModel`, the package's entry point. Its `name:` argument is a `ClaudeModel` value identifying the model, and `auth:` supplies the credential:

```swift
let claude = ClaudeLanguageModel(
  name: .opus5_5,
  auth: .apiKey(ProcessInfo.processInfo.environment["ANTHROPIC_API_KEY"] ?? "")
)
let session = LanguageModelSession(model: claude)
```

The `.apiKey(...)` form shown here is for development. Three more initializer parameters are available when needed: `timeout`, `serverTools` and `baseURL`. Leaving `baseURL` out means `https://api.anthropic.com`.

*How far to migrate.* The move does not have to be total. The model is chosen session by session, so a note-taking app could give its long-document feature a Claude session while other features keep sessions on Apple's on-device model. The app makes that decision by handing each session the model it should use.

Because the package is in beta, its APIs might change while the beta lasts.